Resource and authorization-server metadata, issuer/resource binding, PKCE and explicit account selection are the elements one Automations.app skill uses when an MCP OAuth authorization flow needs a plan or a review. Found in the Claude marketplace inside the plugin MCP Connections - Automations.app, the skill goes by the name `mcp-oauth-connection-review`.